For an upcoming exhibition, a natural history museum needs a specimen catalogue as one CSV file. Its developer wrote a loop by hand: run the agent, inspect the file, describe what is wrong, and run it again. Rows with a blank collection year keep forcing another round.

Claude Managed Agents can take over that loop. When a session (a single agent run) is kicked off with a `user.define_outcome` event and a rubric, the harness grades the agent's work against the rubric and iterates until the rubric passes.

The rubric should hold explicit, independently gradeable criteria. "A tidy catalogue" gives the grader nothing to check, while "a CSV with a numeric `year` column for every specimen" does. This kickoff is the default for jobs with one deliverable, and it replaces a `user.message` kickoff rather than accompanying one.